The vault flow in Claude Managed Agents (beta) takes three steps from you and one from Anthropic. A vault is a credential store that Anthropic manages on your behalf. Create it with the SDK client's `client.beta.vaults.create(...)`, add credentials with `client.beta.vaults.credentials.create(...)`, and reference it when creating a session:

```
vault_ids: ["vlt_..."]
```

From then on, Anthropic auto-refreshes OAuth tokens before they expire and substitutes secrets at runtime.